**A conversation before a capacity review**

Priya had a launch coming and asked Tom how close their organization ran to its Claude API limits.

"You need two numbers," Tom said. "The Rate Limits API, which is part of the Admin API, gives you the configured limits. The Usage and Cost Analytics API gives you past usage. Compare them and you see your headroom." He showed her the first half in the Anthropic Python SDK, run with an Admin API key:

```python
import anthropic

client = anthropic.Anthropic()

rate_limits = client.organization.rate_limits.list()

for entry in rate_limits:
    print(entry.group.type, entry.models or "")
    for limit in entry.limits:
        print(f"  {limit.type}: {limit.value}")
```

Priya asked where the paging logic was. Tom explained that the `for` loop requests further pages on its own, and that `entry.models` can be empty, which the `or ""` handles.

"Our dashboard is TypeScript," she said.

"Then it's `client.organization.rateLimits`. Go and C# call it `client.Organization.RateLimits`, Java has `client.organization().rateLimits()`, PHP has `$client->organization->rateLimits`, and Rust has `client.organization().rate_limits()`."

She mentioned that another team ran on Claude Models on Google Cloud (Anthropic managed). Tom said that team could call the endpoints that read limits, using the platform's base URL and credentials in place of `https://api.anthropic.com` and an Admin API key.

"And if one workspace needs different limits for the launch?"

"Set them from the provisioning code with the same API, and clear them afterward. Nobody has to edit them in the Console. You can also read the workspace overrides back to verify that they match what the automation expects."